**Guidepoint: Expert Interview Transcripts Inside Claude**

Guidepoint is a plugin listed in the Claude marketplace under the description "Real-time access to trusted expert knowledge." Its stated purpose is to embed expert insights directly into research and decision-making workflows, in real time.

The material behind the plugin is a body of expert interview transcripts, meaning written records of interviews with experts. Guidepoint's listing puts the collection at 100,000+ transcripts and describes them as compliance-reviewed. According to the listing, Claude pulls verbatim excerpts from these transcripts. A verbatim excerpt reproduces the words of the transcript exactly, so the reader sees quoted passages from the interviews.

Each excerpt can be traced back to where it came from. The listing says that every source transcript is linked inline, which places the link alongside the material drawn from it, and it gives the aim of this arrangement as "verifiable, trusted data." A reader who wants to check a quotation has a link to the transcript that contains it.

Guidepoint also makes a claim about the people behind the offering. The company says that it is powered by Guidepoint's in-house team of former investment analysts, and that it combines institutional-grade quality with the volume needed for decision-critical work. That statement pairs two properties, quality and volume, and both are Guidepoint's own characterization of what it provides to Claude users.